**I sent `compaction` to the token counting endpoint to preview how small the summary would be, and the number didn't change. Why?**

That is the expected behavior. `POST /v1/messages/count_tokens` accepts the `compaction` parameter but ignores it. The count it returns is for the conversation in `messages` exactly as you sent it, with no summarization applied.

The parameter does its work on the beta `POST /v1/messages` endpoint:

```json
{"compaction": {"type": "summarize"}}
```

There it makes the call a compaction request: the conversation is summarized and the response holds only a `compaction` block with `stop_reason` `"compaction"`. On the counting endpoint, adding or removing the parameter does not alter what is counted.